**Testing a `<claude-code-hint />` emitter**

The `<claude-code-hint />` tag, the line a CLI writes to recommend its official-marketplace Claude Code plugin, can be checked from an ordinary terminal when the CLI gates it on `CLAUDECODE`. For a CLI named `example-cli`, run it with the variable set and confirm the tag line appears on stderr:

```shell
CLAUDECODE=1 example-cli
```

Then run it without the variable and confirm that nothing extra prints:

```shell
example-cli
```